`permissionPolicy:` is the argument of `BetaManagedAgentsAgentToolsetDefaultConfigParams::with()` that sets the default permission policy for a Claude Managed Agents toolset in PHP (SDK 1.0.0+; earlier versions require `type:` on most `::with()` calls). Giving it `BetaManagedAgentsAutoPolicy::with()` selects `auto`, and the resulting object goes to the toolset's `defaultConfig:`.

```php
BetaManagedAgentsAgentToolset20260401Params::with(
    defaultConfig: BetaManagedAgentsAgentToolsetDefaultConfigParams::with(
        permissionPolicy: BetaManagedAgentsAutoPolicy::with(),
    ),
    configs: [
        BetaManagedAgentsWebFetchToolConfigParams::with(enabled: false),
        BetaManagedAgentsWebSearchToolConfigParams::with(enabled: false),
    ],
)
```

A call can then pause for approval, and the code streaming the session's events must answer. Use `deny` when nobody is watching, and never a blanket `allow`.